**Comparison: three "builder" skills in the Enginy plugin for Claude**

Enginy, a B2B prospecting plugin in the Claude marketplace, includes three skills with similar names: ai-message-builder, ai-snippet-builder and ai-research-builder. Going by Enginy's listing, they differ in what they produce and how much text they cover.

| Skill | Scope | Works with | What it is for |
|---|---|---|---|
| ai-message-builder | A whole email per prospect | AI Messages | Personalized emails based on the prospect's company and role |
| ai-snippet-builder | One line across a sequence | Reusable AI snippets | Opening lines, proof points or buying signals |
| ai-research-builder | One question asked about every company on a list | AI Research fields or AI variables | Classifying accounts, scoring prospect fit or saving facts for personalization |

Two of the three produce outreach text. The ai-message-builder skill uses AI Messages to generate full emails at send time, and it includes an unsubscribe option. The ai-snippet-builder skill is narrower: it personalizes a single line, and the snippets it creates can be reused.

Both text skills address incomplete prospect data, in different ways. With ai-message-builder, an example with missing data is previewed. With ai-snippet-builder, there is a fallback for when a detail is missing.

The ai-research-builder skill deals with information about companies. It both creates and tests its AI Research fields or AI variables, and one of its stated uses, saving facts for personalization, relates to the personalizing that the other two skills perform.